Existing Model Context Protocol implementations would have broken if every field in an elicitation schema, the description of the input that a server requests from a user, had to carry a default value. For that reason a server may leave the value out, and a property such as this one stays valid:

```typescript
content: {
  type: "string",
  title: "Message"
}
```

The rejected option was known as required defaults. SEP-1034 (created 2025-07-22, status Final) chose an optional `default` field for string, number and enum schemas instead. Anyone implementing MCP today should check the current specification, since the SEP omits changes made after finalization.